An industry analyst preparing a briefing on US cable providers wants to know which business problem Cox Communications' leadership most hoped to tackle next. Mark Greatrex, president of Cox Communications, spoke to this in a Q&A with Anthropic published June 25, 2026, when asked what he was most excited to build next. He called finding new sources of profitable growth one of the toughest challenges. Greatrex then named the parts of Cox's core business where growth could be restarted: residential broadband, wireless and video, or commercial services. He framed this as a possibility rather than an achieved result, saying that if Cox can restart growth in its core business, "that would be huge."